The "Question Design" list in the interactive-commands reference of the plugin-dev plugin's command-development skill (anthropics/claude-plugins-official) gives five best practices for questions that Claude Code slash commands ask through AskUserQuestion, a tool for gathering user input with options. A question should be clear, specific and unambiguous. Its header, the short label, should be concise. Options should be helpful, with clear labels and descriptions that explain trade-offs. The count of options and questions should be appropriate. Finally, the questions should follow a logical order so that they flow naturally.